JWT client authentication (RFC 7523) is how Claude Platform OAuth (beta) authenticates an OAuth app at the pushed authorization request (PAR), token, and revocation endpoints. The credential is a client assertion: a short-lived JWT that your identity provider signs and your back end sends. The request body carries `client_id`, the JWT in `client_assertion`, and `client_assertion_type` set to `urn:ietf:params:oauth:client-assertion-type:jwt-bearer`. A confidential client can send `client_secret` in place of the two assertion parameters.